Listing Claude Tag Bundles through the Claude Tag API (beta, Claude Enterprise only) and reading their plugins may not reveal everywhere a plugin is attached for Claude in Slack. The places it can miss include all of Slack, a Slack workspace, and a Slack channel where an admin or a member added the plugin. To stop the plugin from loading fully, open claude.ai and remove it from those places as well.